April 16, 2027 is the date to note when planning how long an integration can stay on Claude Opus 4.7, because Anthropic lists the model's retirement as "not sooner than" that day. Counting back twelve months gives the launch date, April 16, 2026. A developer scheduling a move from Opus 4.7 to Claude Opus 5.6, the current Opus model, can treat the 2027 date as the earliest point at which Opus 4.7 could be retired.